A developer newly hired at an investment firm wants to know who runs the finance group in the Model Context Protocol (MCP) community, so he can recognize their names in discussions and find them on GitHub.

The MCP Financial Services Interest Group (FSIG) has two Facilitators, both serving the initial term. One is Sambhav Kothari of Bloomberg, whose GitHub handle is @sambhav. The other is Peder Holdgaard Pedersen of Saxo Bank, whose GitHub handle is @PederHP. Facilitators invite agenda suggestions in a thread in the `#financial-services-ig` channel on the MCP Contributors Discord ahead of each meeting, and they help route detailed technical work to Working Groups. To get a topic in front of Kothari and Pedersen, the developer can reply in that thread, where anyone may post topics or questions.